**Q: Some commands in Anthropic's `ant` CLI start with `beta:`, like `ant beta:worker`. Is that just a label, or does it change the request? I assumed I'd still have to add a header myself.**

The prefix does real work. When an `ant` command carries the `beta:` prefix, the CLI automatically sets the right `anthropic-beta` header, the HTTP header associated with beta features of the Claude API. You don't look up a header value or attach it by hand as you would when composing the same request in `curl`. Type the command with its `beta:` prefix and `ant` supplies the matching header for you.